The SingleStore plugin for Claude Code includes three skills and four slash commands. The skills are `singlestore-cloud-deploy`, `singlestore-integrations` and `singlestore-knowledge`. The slash commands, whose names begin with a forward slash, are `/singlestore-explore`, `/singlestore-local`, `/singlestore-query` and `/singlestore-setup`. SingleStore made the plugin, which is listed in the Claude plugin marketplace and also includes a connector to `mcp.singlestore.com`.